**Q: If the Claude API clears my old tool results, won't the model lose track of having called the tool at all?**

It keeps that knowledge. The `clear_tool_uses` edit, part of context editing on the Claude API (beta `context-management-2025-06-27`), removes the content of older tool results but leaves a short placeholder, so the model still knows the call happened. In the Anthropic Python SDK, the edit goes in `context_management` on a `client.beta.messages.create` call:

```python
context_management = {
    "edits": [
        {
            "type": "clear_tool_uses_20250919",
            "trigger": {"type": "input_tokens", "value": 150_000},
            "keep": {"type": "tool_uses", "value": 1},
        },
    ]
}
```

The result's content is gone from context after the clear, and the prompt cache is invalidated from the edited point forward.